**GetMemoryVersion vs. an entry from ListMemoryVersions: any difference in what comes back?**

Yes, the text. GetMemoryVersion returns every field that a list entry has and adds the version's full `content`. Both calls belong to memory stores in Claude Managed Agents, where a version is an immutable snapshot (`memver_...`) of one mutation to a memory.

```http
GET /v1/memory_stores/{memory_store_id}/memory_versions/{version_id}
anthropic-version: 2026-10-21
anthropic-beta: agent-memory-2026-07-22
x-api-key: <key>
```

Use the list to locate the snapshot you want, then fetch it by ID to read what the memory said at that point. The path needs both the store's ID and the version's ID. This is a beta endpoint, and `agent-memory-2026-07-22` takes the place of `managed-agents-2026-04-01` on it.